**Getting classifier review in scripted runs on a cloud provider**

A script or program that drives Claude on Amazon Bedrock, Google Cloud's Agent Platform, Microsoft Foundry, or a signed-in Claude apps gateway can ask for a classifier model to check its actions by requesting auto mode at startup. How it asks depends on the entry point. A Python Agent SDK program passes this option:

```python
permission_mode="auto"
```

A TypeScript Agent SDK program passes this one:

```typescript
permissionMode: "auto"
```

From the command line, a Claude Code `claude -p` run gets there by adding `--permission-mode auto`.